Claude for Manufacturing's skills confirm a written rate by name, as in "labor rate is confirmed in the plant profile", and not by value. A sentence that says a rate will not be restated while still containing the number counts as echoing it. None of this hides rates from internal use: a rate on file, whether it came from an environment variable or the plant's rates page, is multiplied out and shown on internal artifacts, because that is the point of a cost basis.